Gustavo is marking the test outputs of a skill that writes site-inspection reports for a construction firm. One check says the report "includes a summary". The report has a section titled "Summary" containing a single vague sentence. He is inclined to let it through, since the heading is there.

Under the grading principles for Agent Skills evals, that is a FAIL. Grading evaluates each assertion, a verifiable statement about what the output should contain or achieve, against the actual output. A PASS requires concrete evidence, and the grader doesn't give the benefit of the doubt. Here the label is present but the substance isn't.

Gustavo sets `passed` to `false` for that assertion in the run's `grading.json` and uses the `evidence` field to quote the one sentence, so the record references the output instead of his opinion of it.